**Can Cloudflare see MCP Tunnels traffic?**

*If MCP Tunnels goes through Cloudflare, I assume Cloudflare decrypts our MCP calls along the way. Am I right?*

No. MCP Tunnels, the private beta feature connecting Claude to MCP servers in your private network, is designed so that Cloudflare cannot read MCP payloads. The connection has three independent layers of security:

1. **Outer mTLS** (mutual TLS) between Anthropic and Cloudflare, with IP validation.
2. **Inner TLS**, which encrypts payloads end to end from Anthropic's backend to your MCP Gateway, the Anthropic-provided component you run in your network.
3. **OAuth authentication** at the application layer, on each MCP server.

The second layer answers your question. It ends at your gateway and not at Cloudflare, so payloads stay encrypted while they cross Cloudflare's tunnel.